Which method should a Python developer call so that a refusal from Claude is retried on a backup model? The answer is a beta Messages method, such as `client.beta.messages.create` or `client.beta.messages.stream`. Those are the calls that the retry middleware handles, in Python and through the beta Messages methods of the other Claude SDKs that include it. The middleware belongs to client-side fallback, which is still in beta.

```python
with client.beta.messages.stream(
    model="claude-opus-5-5",
    max_tokens=1024,
    messages=[{"role": "user", "content": "Explain how a hash table works."}],
) as stream:
    response = stream.get_final_message()
```

Here `client` is an `Anthropic` client configured with `BetaRefusalFallbackMiddleware`.